Q: I poked around under `client.messages()` and `client.beta()` for anything about user profiles and assumed the Java SDK for Claude skipped the feature. Is it really missing?

A: It's there, as its own non-beta service directly on the client. The Anthropic Java SDK exposes three operations:

```java
client.userProfiles().create(...)
client.userProfiles().retrieve(id)
client.userProfiles().list()
```

The first makes a profile, the second fetches one by id, and the third lists them. To connect a profile to a message request, take the returned profile id and set it with `.userProfileId(id)` on `MessageCreateParams`. As the feature is non-beta, that is the `MessageCreateParams` from `com.anthropic.models.messages`, sent through `client.messages()`.